Clients in 20 countries on 5 continents are the reach claimed by a European AI and custom software developer on the Claude Marketplace. The company, which began in 2012, presents itself as a trusted technology partner to those clients. It is Accedia, shown in the service partner directory with the Select label.